**`### ERP scope` in data-consolidate**

`### ERP scope` is the part of a plant's profile that records its subsidiary, locations and parts, and the data-consolidate skill in Claude for Manufacturing scopes every ERP pull by it. With no scope set, the skill reports *scope not set* as a gap and asks, "Which of these items are your plant's parts?" It shows what a filter would catch, as in "10 of 515 items start `PN-`". It never picks a filter silently, and never answers "how many parts" with one figure until the scope is answered.